**`/agents/sessions/{session_id}` in the Anthropic Console**

This Console route displays the live trace of a single Claude Managed Agents session, a stateful interaction with a pre-created agent. Tool calls and messages stream into the page in real time, and every session has such a page. The full address is:

```
https://platform.claude.com/workspaces/{workspace}/agents/sessions/{session_id}
```

Fill `{workspace}` with the workspace that the API key belongs to. The value `default` is correct only when that workspace is the organization's Default workspace. Printing the URL immediately after session creation lets the user start watching at once.